Planning an Indian Railways trip often raises questions such as how busy trains look around a certain date, which stations lie near a given place, what timetable a train follows and where its food halts are. A Claude user can get answers to each of these without leaving the conversation by adding RailCore, a connector from the Claude marketplace on claude.com.